# Briefing: the default mode for fallbacks in the Claude API

**What was announced.** On July 24, 2026, Anthropic announced a default mode for the `fallbacks` parameter of the Claude API. The mode was released in beta. Anthropic's changelog filed the entry under the Safeguards feature for API accounts and titled it "Let the API pick the fallback model after a refusal".

**The terms involved.** A refusal occurs when a model declines a request, and refusals are grouped into refusal categories. A fallback model is the model on which a declined request is tried again. The default mode ties these together by applying Anthropic's recommended fallback models according to the category of the refusal.

**What it changes for developers.** With `fallbacks` set to `"default"`, the choice of fallback model moves from the developer to the API. According to Anthropic, this removes two jobs: developers don't have to choose the models themselves, and they don't have to write retry logic.

**Status and requirement.** The mode is part of server-side fallback, in which the API performs the retry. As of July 24, 2026, server-side fallback was in beta. A request that uses the `"default"` mode needs the `server-side-fallback-2026-07-01` header. The date inside that header name, 2026-07-01, differs from the July 24 date of the announcement.